Read-only access to user content in Claude's Compliance API is still wide access. A credential with no delete permission can open all chats, files, projects, and session transcripts across each organization in its coverage, even material the primary owner never viewed. The permission behind that reach is `read:compliance_user_data`. An eDiscovery tool that reads chats and files needs a Compliance Access Key with this scope, and it can go without `delete:compliance_user_data` as long as it removes nothing.